Policy drift in the openshell-policy quickstart (Anthropic's claude-quickstarts repository) waits for the next work item. A rule approved by hand, a narrowed ceiling (the signed maximum of network access for a kind of agent) or a changed gateway setting is noticed only when a session's next work item arrives. The architecture document suggests a fix: the reviewer loop already lists every sandbox, so it could prove each one whose policy revision changed and stop those that fall outside the ceiling.